**Why Claude Desktop may connect without showing the agency's identity provider**

A Claude for Government member signs in on the web, connects Claude Desktop moments later, and may not be sent to the agency's identity provider a second time. That can happen whenever the same browser is used for another sign-in within a few minutes of the first. Outside that exception, a tenant with single sign-on connected redirects sign-ins to its identity provider.